Whatever comes first in Claude's response is what a sewing-pattern chat app saves as the reply. That breaks whenever the first item is a thinking block. The developer needs a dependable way to choose what enters the chat history.

A response's `content` is a list of blocks, each with a `type` such as `text` or `thinking`. The `ConversationManager` multi-turn pattern for the Anthropic Python SDK, an application-defined class that holds the history in `self.messages`, selects by type:

```python
assistant_message = next(
    (b.text for b in response.content if b.type == "text"), ""
)
self.messages.append({"role": "assistant", "content": assistant_message})
```

The expression takes the first text block and falls back to an empty string if the response has none. Only that one block is stored as the assistant turn, so any later text blocks and all other block types stay out of the history.